**I'm moving to Claude Code in the desktop app so my work runs only on my computer. Can I carry over a Cowork task, or do I have to explain everything again?**

You can bring it along in three steps:

1. Open the Cowork task and select **Download task data**.
2. Unzip the download, then open the resulting folder in Claude Code.
3. Run the command below to pick up with your context.

```
/port-task-data
```

The order matters: the command comes last, after the unzipped folder is open in Claude Code in the Claude Desktop app. Running `/port-task-data` lets you continue with the context from the Cowork task.